Seven days is the longest session limit that a Console Admin can select, with 3 days and 1 day as the shorter alternatives. The 14-day and 28-day options belong to Claude Enterprise organizations and are not among the Console choices. The three Console values are listed in the dropdown for Shortened session length, located in the Policies section of the Security page.